A lower TTFT (time to first token) indicates that a language model can start generating its response faster after receiving a prompt. The result is a more seamless and engaging user experience. TTFT serves as an important indicator of responsiveness, and it is particularly relevant when Claude or another model powers a chatbot, an interactive application, or a real-time system whose users expect quick initial feedback.